# How the Claude apps gateway negotiates a sign-in with your identity provider

The Claude apps gateway signs developers in through OpenID Connect (OIDC) with your identity provider (IdP). Three values must agree between the gateway and the IdP: the scopes requested, the way the authorization code comes back, and the address it comes back to.

**Scopes.** A scope names something the gateway asks the IdP to grant. By default the gateway requests `openid profile email offline_access`. An IdP that rejects scopes it doesn't recognize reports an unknown or unsupported scope error. In that case, set `oidc.scopes` in `gateway.yaml` to exactly the list the IdP accepts, and keep `openid` in it, because that scope is required. Take care with `offline_access` when you override the list. An override that leaves it out stops sessions from renewing silently, so put it back if your IdP supports it.

**Response mode.** The gateway requests `response_mode=query`. An IdP that returns the code with `response_mode=form_post` instead auto-submits it as a cross-origin POST to `/oauth/callback`. The developer finishes signing in at the IdP and then the callback fails. Chrome reports a Content Security Policy (CSP) error, and Safari shows "this sign-in link has expired". The remedy lies with the IdP, which must honor `response_mode=query`.

**Redirect address.** The `redirect_uri` the IdP receives depends on `listen.public_url`. A login that succeeds locally and fails behind an ALB load balancer points to a `public_url` that still names the local or inner `http://` origin. Set `listen.public_url` to the external `https://` origin, then register `<public_url>/oauth/callback` with the IdP.